**I figured a replay would collapse my `status: "running"` placeholder and the later result for that async tool call into one block. True?**

No, the Claude SDK helper for message threads (beta) doesn't merge them. A replay is the new create request with the full conversation that the helper sends when, for example, a continue request returns `thread_not_found`. For async tools, that replay resends two kinds of block as your application sent them: a `tool_result` block with `status: "running"`, and a later block for such a call. Watch for one related case: if a call to the helper fails before a response starts, such as with an API error, the helper drops the messages you gave to that call, so send them again.